A student in a civil rights clinic has spotted a soft spot in her client's claim and written pages of analysis about it in the case notes. A routine update to the client is due, and she wonders whether that material belongs in the letter.

Under the `status` skill of the legal-clinic plugin, in Anthropic's anthropics/claude-for-legal repository, it does not. For client-facing updates, produced with `/legal-clinic:status client`, the skill tells Claude to leave out three things: legal analysis, jargon and weaknesses in the case. On analysis, its comment is that clients "don't need to know the IRAC," IRAC being its example of legal analysis. Weaknesses stay out unless it is time to have that conversation, and the skill makes that timing a call for the professor, not for a status update. The student should raise her concern with her supervisor.